**Separating tool failures from thrown errors in MCP Inspector load data**

A call in an MCP Inspector load test can succeed, return a result that reports a failure, or throw without producing a result, as a request timeout does. The per-call NDJSON file from the CLI's `--load --output <path>` distinguishes these cases through `outcome`, using the values `ok`, `tool_error` and `error` respectively. Both failure kinds come with a `message`: the text of the result for `tool_error`, and the thrown message for `error`.

```json
{"seq":18,"worker":0,"startMs":415.02,"latencyMs":30001.4,"outcome":"error","message":"Request timed out"}
```